A woodworking-plans site has each plan on disk, and its Node script already opens one with `fs.createReadStream("bookshelf.pdf")`. The developer wants to hand that stream to Claude Platform and state clearly that it is a PDF.

The destination is the Files API, which stores a file for use in Messages API requests. In the TypeScript SDK, the `toFile` helper wraps the stream for upload. It is a named export of `@anthropic-ai/sdk`, so it goes inside braces in the import. The call must be awaited, and the third argument carries the MIME type:

```typescript
import Anthropic, { toFile } from "@anthropic-ai/sdk";
import fs from "fs";

const client = new Anthropic();

const uploaded = await client.files.upload({
  file: await toFile(fs.createReadStream("bookshelf.pdf"), undefined, {
    type: "application/pdf",
  }),
});
```

The second argument is passed as `undefined` here. Calling `client.files` takes SDK 0.119.0 or later and no beta header.